# Decision guide: live PowerPoint tools or the pptx-author skill

Anthropic's financial-services repository on GitHub offers its agents in two forms: as Claude Cowork plugins, and through the Claude Managed Agents API. The market-researcher agent plugin includes a skill for slide decks, stored at `plugins/agent-plugins/market-researcher/skills/pptx-author/SKILL.md`. Whether Claude should use it depends on the tools present in the session.

**Question 1: Are the `mcp__office__powerpoint_*` tools available?**

If they are, the agent is in Cowork plugin mode, and pptx-author says not to use it. Those tools are preferred because they drive the user's live PowerPoint document with review checkpoints.

**Question 2: Is the session headless, with a deck due as a file?**

Headless here means a managed-agent session (the skill also calls it CMA mode) with no Office app open. When such a session has to deliver a deck as a file artifact, pptx-author applies. It produces a `.pptx` file on disk and describes itself as "the file-producing fallback for headless runs."

**What choosing pptx-author commits Claude to**

- The deck goes to `./out/<name>.pptx`, and Claude creates `./out/` if the folder does not exist yet.
- Claude's final message gives the relative path of the file, so that the orchestration layer can collect it.
- Nothing leaves the session by Claude's hand. Under the skill's "No external sends" convention, it writes a file and never emails or uploads it.